A separate worker agent is what a Claude Managed Agents (beta) multiagent setup gains after the `self`-only roster. It is created on a smaller current-generation model: Claude Haiku 5.5, or Claude Sonnet 5.6 when its tasks need more judgment. Its ID is then listed beside `{"type": "self"}` in the coordinator's roster, the set of agents available for delegation. In Python:

```python
worker = client.beta.agents.create(
    name="Web researcher",
    model="claude-haiku-5-5",
    system="Answer exactly the question you are given.",
)

multiagent = {"type": "multiagent_20261001",
              "subagents": {"type": "enabled",
                            "predefined_agents": [worker.id, {"type": "self"}]},
              "workflows": {"type": "enabled", "predefined_agents": [worker.id]}}
```